**`user-invocable: false`**

`user-invocable: false` is a frontmatter setting in a Claude Code skill's `SKILL.md` that makes Claude the only one able to invoke the skill. The user cannot invoke it. It is meant for background knowledge that isn't actionable as a command. A `legacy-system-context` skill that explains how an old system works is a typical case: Claude should have that knowledge when it is relevant, but `/legacy-system-context` is not a meaningful action for a user to take.

```yaml
user-invocable: false
```